Lucía runs a hosted bug-fixing agent that clones a customer's repository into a sandbox for each job. Customers want it to follow the team-specific procedures that they keep alongside their code, and she had started sketching a separate upload service to deliver them.

If those procedures are project-level Agent Skills, she doesn't need that service for them. A project-level skill is a directory containing a `SKILL.md` file that lives in the repository, for example under `<project>/.agents/skills/`. For a cloud-hosted or sandboxed agent this scope is often the easiest case: when the agent operates on a cloned repository, even inside a sandbox, the skills travel with the code and can be scanned from the repo's directory tree.

Lucía scans the clone at session startup. User-level and organization-level skills are different, because they don't exist in the sandbox and must be provisioned from outside.